For videos where a product has to match its reference image, the QuickDesign skill recommends Seedance R2V, the reference-to-video model, over Sora 2 Image-to-Video (`sora2-i2v`). The skill's reasoning is that Sora 2 sometimes reinterprets small details, with shirt color and room props as its examples. That happens because the model takes only one `--image` and supports no `@Image1`/`@Image2` labels, which leaves the picture as a hint without anchoring the output. The skill is part of the anthropics/claude-plugins-community repository.